**Can last quarter's eval results pick this model's setting?**

A team holds a spreadsheet of eval scores for Claude Fable 5 at every effort level and wonders whether the winning level transfers to Claude Fable 5.1. It should test again: identical labels stand for different amounts of thinking on different models. The fresh comparison covers `low`, `medium`, `xhigh`, and `max`, each measured on the team's own evals. The baseline to start from is the level that Claude Fable 5.1 uses by default, `high`.